While inspecting Claude Code requests, a developer focused on cost notices a short piece of text at the top of the system prompt that he never wrote. It includes a value tied to the conversation, and he worries it will spoil prompt caching.

This is Claude Code's attribution block. Claude Code prepends it to the system prompt, and it holds the client name, the client version and a fingerprint derived from the conversation. The `api.anthropic.com` endpoint removes the block before processing, so first-party prompt caching isn't affected.

That removal has a condition: the block must arrive unchanged and as the first system block. As long as any gateway in his path forwards the `system` array as Claude Code sent it, he has nothing to change for requests going to `api.anthropic.com`.